**Q: I ran `claude plugin eval --allow-tools Bash formatter` and it didn't seem to pick up my plugin name. Does argument order matter?**

It does. In Claude Code's `claude plugin eval` (v2.1.269 or later), the target, meaning the plugin or case file to evaluate, should come before `--tag`, `--allow-tools`, `--disallow-tools`, and `--json`. A target written after one of those options can be read as a tag, a tool name, or the JSON output path. In your command, `formatter` follows `--allow-tools`, so it can be taken as another tool name.

Move the target to the front:

```bash
claude plugin eval formatter --allow-tools Bash
```

The same ordering keeps `--json` from treating your target as its output path.